A debate-practice app plans a panel showing every word Claude considered before choosing a rebuttal. The developer inspects the Messages API response and finds nothing to display.

Claude's reasoning, called thinking, comes back in thinking blocks ahead of the answer, but a block never holds the raw thinking as readable text. Its `thinking` field contains either a summary or no text, and the default is no text:

```json
{
  "type": "thinking",
  "thinking": "",
  "signature": "EosnCkYICxIMMb3LzNrMu..."
}
```

A word-for-word transcript is therefore unavailable, and the `signature` is an encrypted copy of the full thinking that Claude can pick up in a later turn. The panel can show a readable summary. In Python, the request passes `thinking={"type": "adaptive", "display": "summarized"}`, and `block.thinking` then carries the summary at the same cost.